"The small gray box under the second heading, left of the dropdown." A sales rep has typed three versions of that sentence while trying to tell Claude which field on the expense page she means. She also has a photo of a taxi receipt that needs attaching.

Claude in Chrome, the browser extension, accepts visual context. She can capture a screenshot of a specific screen region, or upload an image, to point Claude to the exact button, field, or detail. That is much faster than describing a complex layout in words.

The receipt is covered by image uploads. She gives Claude the image and tells it where to upload it, whether the destination is an expense report, a form attachment, or a picture upload.